**I have 250 past sessions. Can they all go into one dream, and will the call block until it's done?**

They can't, and it won't. A single dream in Claude Managed Agents accepts 1 to 100 sessions, so choose at most 100 of the 250 for any one dream. A dream is also an asynchronous job, which means that creating it does not wait for the result.

It takes two inputs with different roles. The pre-existing memory store is what Claude verifies, deduplicates and reorganizes. The sessions supply past transcripts, which Claude mines for patterns and insights to fold into the output. Dreams are in research preview on the Claude API.